Helen, an editor responsible for a news site's comment section, asks her engineers one question: "If we use AI to screen comments, is the AI the one saying yes or no?"

In the design from Anthropic's "Content policy enforcement with Claude" cookbook, it is not. Claude runs in exactly two places, the compiler and the extractor, and neither one decides the verdict.

The compiler works during authoring, when policy prose is compiled into a validated, versioned ruleset. The extractor works at runtime, pulling typed fields from each submission. A rule engine then applies the ruleset to those fields and produces the verdict. That engine is a pure function with no model calls, so the same inputs always give the same result. For Helen's site, Claude would read the policy and the comments, and ordinary code would make the decision.